Miguel is a freelance developer with access to several separate areas on Render, one for each client. He worries that a request meant for one client's project could be carried out on another's.

Render's official MCP server, listed in the Claude marketplace as the Render connector, scopes everything it does to a workspace that the user chooses. Creating services, triggering deploys, reading logs and running queries all happen within that chosen workspace. The server's tool list has three workspace tools:

```
list_workspaces
select_workspace
get_selected_workspace
```

Going by their names, the first lists workspaces, the second picks one, and the third reports the current choice. Miguel can choose the right client's workspace before asking for any change, and can ask which workspace is selected whenever he moves from one client to the next.